**Building a little admin view of what we've uploaded to Claude. Which fields can I print for each entry when listing files in Python?**

Each file object that comes out of `client.files.list()` in the Claude Python SDK exposes `id`, `filename` and `size_bytes`. The `id` is the Files API file ID, which is what you pass to other calls such as `client.files.delete(...)`. The `filename` is the name, and `size_bytes` is the size in bytes.

```python
for f in client.files.list():
    print(f"{f.id}: {f.filename} ({f.size_bytes} bytes)")
```

Loop over the result itself, as shown, so the SDK auto-paginates and your view covers every page. For a file's MIME type, call `client.files.retrieve_metadata(...)` with its ID and read `mime_type`. These calls need SDK 0.124.0 or later and no beta header.